**My teammate is visiting our office next week and asked me to grab her a desk. I've got Robin (Workplace) hooked up to Claude. Can I book it for her, and fix it later if her plans shift?**

Yes, provided you have delegate permission in Robin. The Robin (Workplace) integration lets you book a desk through Claude for yourself, and booking for a colleague requires that delegate permission. Once a booking exists, it isn't locked in: you can ask Claude to extend it, shorten it, move it or cancel it. Without delegate permission, the booking you can make through the integration is one for yourself.